**The `anthropic_beta_claude_tag_*` Terraform resources**

The `anthropic_beta_claude_tag_*` resources are part of Anthropic's provider for Terraform, a tool that manages systems from configuration files. They call the Claude Tag API on your behalf. Because the settings live in configuration files, a change to Claude's behavior in Slack goes through the same review as your infrastructure. Examples include `anthropic_beta_claude_tag_slack_channel` and `anthropic_beta_claude_tag_slack_workspace`. The Claude Tag API is in beta and is limited to Claude Enterprise organizations.